**Setting up the Law Student Plugin for one student**

To be calibrated to a particular student, the Law Student Plugin in Anthropic's claude-for-legal repository needs to learn which classes that student takes, which bar jurisdiction applies, whether they prefer being drilled (drill-me) or having things explained (explain-to-me), and what materials they have. It gathers this on the first run through an interview and intake. All of the plugin's skills are called in the form `/law-student:<skill-name>`, and the one for this first step is:

```
/law-student:cold-start-interview
```